A round of at least $100M stands out in a weekly deal flow digest, and so does one whose post-money valuation crosses $1B (a new unicorn) or reaches 2x or more of the last known valuation. A down round, with its pricing trend marked down, also qualifies, as does a company that raises again within 6 months or a deal with an unusually large investor syndicate. These are the conditions under which the funding-digest skill in S&P Global's plugin (anthropics/financial-services) instructs Claude to label a round "Notable".